**The background job that would not be deleted**

Lucía, a QA engineer, deletes a Claude Code background session in agent view, and the session is still listed afterward. Its worktree came from her team's `WorktreeCreate` hook, and a teammate wrote the cleanup script.

That script is a `WorktreeRemove` hook. When it exits non-zero and the directory at `worktree_path` still exists afterward, the removal fails, and in a background-session delete the session stays too. The refusal message in agent view gives her three things: how the hook ended, such as `exited 1`; a quote of the start of the hook's stderr; and whether deleting the session again removes the directory anyway.

She reads the third part before retrying, since the directory may hold work she needs. She also asks her teammate to print the reason for failing first on stderr, because only the start is quoted.